**Spend Limits API shows "50000" for a member. Is that fifty thousand dollars?**

*I'm new to our Claude Enterprise admin tooling and nearly escalated this to finance.*

For a USD organization, that value is $500.00. Every monetary value in the Claude Enterprise Spend Limits API is a string in minor units of your organization's billing currency, which means cents for USD. To display dollars, parse the string as a decimal and divide by 100. Steer clear of binary floating-point for large values. In Python, the standard library's `Decimal` type does the job:

```python
from decimal import Decimal

dollars = Decimal("50000") / 100  # 500 dollars
```

The same format covers both a limit's `amount` and a member's `period_to_date_spend`.